**Q: GitLab connector is connected in Claude Tag, but Claude can't clone our private project. Bad token?**

The clone fails no matter how good the token is. Claude Tag's GitLab connector is API-only: the personal access token authenticates requests to the GitLab API, and it does not authenticate git. Over HTTPS, cloning a private project fails, and so does pushing to any project, even with the connector in place. Claude can still read repository contents through the API. If you need a repository cloned into Claude's session workspace, that repository has to be connected through GitHub instead.